**Review of a test plan for sensitivity label blocking in Claude's Microsoft 365 connector**

An Owner had just added a Microsoft Purview label to the blocklist in Claude's sensitivity label blocking (beta, Enterprise plans) and drafted this test:

1. Pick a password-protected Word file with the label.
2. Label an email from my own account.
3. Ask Claude to open both right away.
4. Confirm that yesterday's chat no longer shows the text.

**Step 1 proves nothing about the list.** The connector returns a notice for any file whose label can't be determined, and a password-protected file is such a case. Choose a OneDrive or SharePoint file with a blocked label that doesn't apply encryption.

**Step 2 needs another sender.** Use a labeled email sent from a different account.

**Step 3 is too early.** Allow a few minutes after labeling and 30 minutes after changing the list, the window in which changes usually reach the connector. A pass is Claude explaining that it can't show the content or saying that it can't find it.

**Step 4 expects the wrong thing.** Content Claude already read stays in existing chats.

More checks are available. Renaming, moving, copying, or deleting the blocked file should be refused. Replacing content is refused under any label Microsoft reports, because that could remove the label, so it doesn't test the list. Opening the blocked email's attachment should yield a notice, and listing or searching its mail folder, or searching a shared mailbox, should omit emails with blocked or undeterminable labels. Replying to, forwarding, moving, changing, sending, or deleting such an email or draft should be refused, and one blocked message refuses an action on a whole thread or several emails.